`zoom-meeting-sdk-web-component-view` is a skill in the partner-built Zoom plugin, which lives in Anthropic's knowledge-work-plugins repository on GitHub. Its subject is Zoom Meeting SDK Web Component View, a set of embeddable Zoom meeting components with a Promise-based API. The skill's front matter marks it `user-invocable: false` and lists trigger phrases, among them these four:

```yaml
name: zoom-meeting-sdk-web-component-view
user-invocable: false
triggers:
  - "meeting sdk component view"
  - "zoommtgembedded"
  - "zoomapproot"
  - "custom meeting ui"
```